**Q: Latency is our pain point. How much faster is Claude Opus 5.5 at low effort, and what does the speed cost in quality?**

It depends heavily on the task. Anthropic compared Claude Opus 5.5 at `low` effort with `medium`, its default on the Messages API, on three task sets:

| Task set | Time for a typical task at `low` | Score at `low` | Attempts per task |
| --- | --- | --- | --- |
| DRACO | 84% less | 13.3 points lower | 3 |
| HLE | 30% less | 3.4 points lower | 3 |
| Internal physics problems | 47% less | 14.0 points lower | 4 |

HLE had the smallest speedup and the smallest loss, while physics lost the most points. Measure both time and score on your own tasks before lowering `effort`.